A developer testing a podcast-summarizing pipeline ran it from 10:43 to 15:43 UTC and asked for hourly Claude usage over exactly that window. The result includes earlier traffic and misses the last 43 minutes.

The Usage and Cost Analytics API (beta) rounds both ends of the range down. `starting_at` and `ending_at` each move back to a UTC bucket boundary, where the bucket is the period chosen by `time_bucket_width` (`1m`, `1h`, or `1d`). With `time_bucket_width=1h`, `2026-09-01T10:43:00Z` is treated as `2026-09-01T10:00:00Z`, and `2026-09-01T15:43:00Z` as `2026-09-01T15:00:00Z`. The response covers 10:00 to 15:00 UTC.

Removing the bucket doesn't help, because the ends are then rounded down to the hour. To include the end of the run in hourly data, she sets `ending_at` to `2026-09-01T16:00:00Z`. For minute boundaries, `time_bucket_width=1m` fits, as her five hours are within its 24-hour maximum.